mastodon-media-alt-text is the skill for media descriptions in Mastodon Posts Skills - Automations.app, a plugin in the Claude marketplace. According to the listing, it writes accurate image descriptions, accessible chart summaries and media notes for Mastodon drafts. While writing them it avoids sensitive details, accessibility omissions and invented visual content.